A coding agent startup suspects that long sessions lose Claude Fable 5.1's earlier reasoning whenever their harness trims old tool output. They have a test slice of fifty recorded sessions and want each replayed request to say what was lost.

Claude Fable 5.1 has preserved thinking, a check that the conversation before each replayed `thinking` block is unchanged. To measure breaks, every request in the slice needs two things. The first is the beta header:

```http
anthropic-beta: thinking-binding-controls-2026-08-01
```

The second is the behavior, set explicitly in the body:

```json
"thinking": {"type": "adaptive", "block_binding": {"prefix_mismatch_behavior": "drop_block"}}
```

Together these turn enforcement on for every request and add the report to the response. With `drop_block`, reasoning after an edit point is removed, and the top-level `input_transformations` array lists each removed block as a `thinking_dropped` entry. Both pieces belong on all requests in the slice.